Flagging content that may be harmful, blocking some responses, and tightening detection for people who repeatedly violate policies are three things Anthropic does to protect people who use Claude. The features responsible are, in that order, detection models, safety filters on prompts, and enhanced safety filters. None of them is failsafe, by Anthropic's own account: harmless content can be flagged (a false positive) and harmful content can be missed (a false negative).